**Q: One of my Claude API requests got refused, and I want to resend it to a different model. My long prompt was already cached on the first model. Do I have to pay to write that cache all over again?**

You can get the cache-read rate if the refusal's `stop_details` included a `fallback_credit_token`. In the beta Create a Message Batch endpoint (`POST /v1/messages/batches`), put that token in the retry's `params`:

```json
{"fallback_credit_token": "<token from stop_details>"}
```

The retry's cache-creation tokens for the prefix that was warm on the refusing model are then billed at the cache-read rate. Redemption requires the same organization and workspace, the same request body (optionally extended by one appended `assistant` message holding the partial output), the same platform and an eligible fallback model, all within 5 minutes of the refusal. Any mismatch returns a 400 error.